Trigger, context and steering are the three kinds of decisions that sit behind any Claude Code routine, according to the billing for a Code with Claude session. The same billing says routines make Claude Code a proactive teammate. Attendees were told that they would learn these three decisions and watch one routine being built from start to finish. The session that made this promise was the one on building a proactive agent workflow with Claude Code.